**Q: I'm new to the Zoom plugin for Claude. My app has to create meetings and also react when they start. Is there anything in the plugin about doing both?**

Yes. The partner-built Zoom plugin in Anthropic's knowledge-work-plugins GitHub repository has a guide for this among the references of its general skill, titled "Automatic Skill Chaining: REST API + Webhooks". It gives executable patterns for a workflow with two halves. One half is synchronous REST API operations, such as creating a meeting and getting the result back at once, which belong to the `zoom-rest-api` skill. The other is asynchronous event processing, such as handling Zoom's `meeting.started` event, which belongs to the `zoom-webhooks` skill. The file is `partner-built/zoom-plugin/skills/general/references/automatic-skill-chaining-rest-webhooks.md`.